The MRPeasy plugin, which gives Claude read-only access to the MRPeasy manufacturing ERP, has each person sign in with their own MRPeasy account. What appears after sign-in depends on that person's MRPeasy user rights: the user sees only the data that those rights allow, and nothing beyond it.